**Q: My manager wants a budget line for adding live web lookups to our Claude app. We estimate 20,000 searches a month. What number do I give her?**

On the Claude API, the web search tool costs $10 USD per 1,000 searches, so 20,000 searches come to $200 USD in search fees. That isn't the whole bill: the fee is charged in addition to standard token costs for search-generated content. The results that a search brings back count as input tokens, so the budget needs two parts, a search line at $10 per 1,000 and a token line for the content that those searches add to your requests.